`AWS_BEARER_TOKEN_BEDROCK` has two readers among Anthropic's tools. The Anthropic SDK picks up the variable when it resolves credentials from the environment, and the `ant` CLI reads it as well. Its value is a bearer token, which authenticates Claude requests on Amazon Bedrock's `bedrock-runtime` endpoint instead of AWS credentials. The variable is optional for SDK clients, which can be given the token in code.

```bash
export AWS_BEARER_TOKEN_BEDROCK="your-bearer-token"
```